**Q: How do we decide which code changes are risky enough to need close human review? Is there a process Anthropic recommends?**

Anthropic's "The path to an AI-native SDLC" (December 17, 2026) advises asking a senior engineer and your control owner to sort recent changes into three lists, with a rationale: exploration, routine and critical. Its examples are prototypes and throwaway scripts for exploration, small and well-tested changes for routine, and payments and authentication for critical. Ideally the decisions are driven by a review of industry regulations and the scope of impact, along with data on past incidents, issues, reverts and fix-forwards. The authors call this step essential because it constrains which bottlenecks you can remove.